A graduate student ran a document-wiki build on Friday, rebooted her Linux laptop over the weekend, and on Monday cannot find the records she meant to compare with a second run.

The location explains it. The knowledge-wiki quickstart from anthropics/claude-quickstarts writes run records to a new folder under the system's temporary directory. On Linux the path is:

```
/tmp/knowledge_wiki-<uid>/runs/
```

That folder is readable only by the user who ran the notebook, and most systems clear the temporary directory when the machine restarts. To keep the records somewhere lasting, she sets `COOKBOOK_RECORDS_DIR` for her next run of `distill_documents_into_knowledge_wiki.ipynb`. Without that setting, the temporary folder is where the quickstart puts them.